**Streaming a turn with the Python thread helper. If I break out of the loop once I have what I need, is any cleanup required?**

Yes, close the stream. A turn streamed through the SDK helper for message threads, the beta Messages API feature that keeps a Claude conversation on the server briefly, must end in one of two ways: you read the stream to its end, or you close it. Either one leaves the thread free for the next turn.

So any early exit in your code, such as a `break` or an exception handler, should close the stream before you send the next message. The rule holds for the helper in Python (`anthropic` 2.2.0 or later) and equally in TypeScript, C#, Go, Java, PHP and Ruby.